# Code review: a Python handler for plugin scan reasons

The function under review takes the `content_scan` object of a plugin version, parsed from a Claude Platform Plugins API response, and picks a next step. Its requests send the `ce-plugins-2026-09-01` beta.

```python
def next_step(scan):
    if scan["reason"] == "scan_invalid_archive":
        return "get a new scan"
    return "edit files to address: " + str(scan["reason"])
```

**Comment 1: `status` is never read.** The meaning of `reason` depends on it. When `status` is `errored`, the object has no `assessment`, and `reason` explains why the scan errored. The last line would tell a developer to edit files over something that is not a finding about their content.

**Comment 2: the comparison cannot match.** Requests that send the `ce-plugins-2026-09-01` beta get the errored-scan reasons with hyphens where the underscores would be, so this client sees `scan-invalid-archive`. The same holds for `scan_did_not_finish` and `scan_unavailable`. Normalize before comparing.

**Comment 3: the remedy is wrong.** `scan_invalid_archive` means the archive was refused or could not be processed, and the files' contents were never checked. Scanning again changes nothing; the archive has to be fixed.

Suggested replacement for the errored branch:

```python
ACTIONS = {
    "scan_invalid_archive": "fix the archive",
    "scan_did_not_finish": "get a new scan",
    "scan_unavailable": "check the unavailable result first",
}

def errored_step(scan):
    if scan is None or scan["status"] != "errored":
        return None  # handled elsewhere
    reason = scan["reason"]
    if reason is None:
        return "compliance configuration prevented the scan"
    return ACTIONS.get(reason.replace("-", "_"), "needs review")
```

This version gives the same answer for hyphenated and underscored values.